**Making the "Share" button appear on a Claude skill**

A missing "Share" button on a skill in a Claude Team or Enterprise organization can mean that no owner has switched on sharing yet. The button shows up only once an owner opens Organization settings > Skills and turns on one or more of the sharing toggles there. Two of those toggles begin in the off position: Share with organization and Share with groups.